**My MCP App view connects first and attaches its handlers afterward. Does the order matter?**

Yes. Set the handlers before calling `connect()`, so that the first tool-input and tool-result notifications aren't missed. In the JavaScript browser client of the MCP Apps SDK, which the UI uses to talk to the host rendering it in a Claude conversation, the pattern is:

```js
const app = new App({ name: "Dice View", version: "1.0.0" });
let lastArgs = { sides: 6, count: 1 };
app.ontoolinput = ({ arguments: args }) => { if (args) lastArgs = { ...lastArgs, ...args }; };
app.ontoolresult = show;
await app.connect();
```

`app.ontoolinput` receives the tool's `arguments`. `app.ontoolresult` is where the host pushes the tool result, and `show` here stands for your own function that draws it. `await app.connect()` performs the handshake with the host and comes last.